**Two context editing caveats for `advisor_20260301`**

Context editing on the Claude API carries two caveats when a request uses the beta advisor tool (`advisor_20260301`). `clear_tool_uses` is not fully compatible with advisor tool blocks. `clear_thinking` with any `keep` value other than `"all"` shifts the transcript quoted to the advisor model each turn, which causes advisor-side cache misses. Those misses raise cost and leave advice quality unaffected. Setting `keep: "all"` preserves the advisor's cache stability.